A backend lead runs Claude Code with teammates working through tasks. Sometimes a teammate goes quiet, or a task gets marked finished, while the linter still reports errors, and he reopens the work by hand.

Two hook events, points where Claude Code runs his script automatically, cover this: `TeammateIdle` and `TaskCompleted`. For both, exiting with code 2 or returning a top-level block keeps the teammate working or keeps the task open:

```json
{
  "decision": "block",
  "reason": "Lint errors remain"
}
```

The `continue` field points the other way. When the hook returns `continue: false`, the teammate goes idle, so it is not a way to hold work open. One exception applies: on a `TaskUpdate` call, Claude Code ignores `continue: false`.